**Two apps, same caching, different speedups**

*We added `cache_control` markers to two Claude API services. The one with a huge reference manual in its prompt responds much sooner now, while the other barely changed. Did we misconfigure one?*

Probably not, though confirm cache reads in each service's usage data. Prompt caching lowers time to first token (TTFT), the wait before output begins, because a call that reads the cache skips reprocessing the cached prefix. The saving applies to every call that reads it, and it grows with how much of the prompt is cached. A long manual gives the cache plenty of work to skip, so the gain can be large. A short prompt gives it little. The actual seconds also depend on model, workload, traffic load, time of day and network.